**Q: Can I promise finance a saving if we let Claude Code's automated search loose on our agent?**

Don't promise one. Anthropic ran two searches on tau2-bench retail, both on earlier models, and the outcomes were mixed. The search that began from the lower-cost model at its default effort kept nothing at all. The one that began from Claude Opus 5 ended at Claude Sonnet 5 with `low` effort, 61% cheaper and within 2 points. That result was marginal, though. Its pass rate remained inside the band fixed before the search by only a fraction of a task, and it finished under the stricter floor the search applied to its own verdicts. A `/claude-api hillclimb` run on your workload may therefore return a thin win or none.